**Q: What are the Gradle coordinates for the MCP Kotlin SDK, and which version should I pin?**

The Model Context Protocol (MCP) Kotlin SDK is `io.modelcontextprotocol:kotlin-sdk`, resolved from Maven Central. These are the relevant parts of `build.gradle.kts` in the Kotlin weather server tutorial, which pins version 0.16.0:

```kotlin
val mcpVersion = "0.16.0"

repositories {
    mavenCentral()
}

dependencies {
    implementation("io.modelcontextprotocol:kotlin-sdk:$mcpVersion")
}
```

To see the latest versions, check https://github.com/modelcontextprotocol/kotlin-sdk/releases. Keep protocol compatibility in mind as well: the tutorial's server uses MCP protocol version 2025-11-25, as supported by the latest stable Kotlin SDK release, and clients that support only 2026-07-28 cannot connect to it.